**MCP Inspector**

The MCP Inspector lets developers validate an MCP server's auth flows outside Claude. It is a resource for the Model Context Protocol itself rather than for Claude's client, and it is found at modelcontextprotocol.io/docs/tools/inspector. Someone building a server to be used as a Claude connector uses the Inspector as one part of testing, alongside testing against the real Claude client by adding the server as a custom connector.